`Connection error` is a Claude Code status for an MCP (Model Context Protocol) server that didn't start or whose URL didn't respond. Claude Code adds no failure detail to it on any version, so the diagnosis has to come from a direct test. For an HTTP server, which is hosted at a URL, request the URL from your machine:

```bash
curl -I <url>
```

For a stdio server, which runs as a local process, type its configured command into the terminal and read the underlying error it prints.